**Postmortem: a bug-triage agent on Claude Opus 4.8 after an effort cut**

*What changed.* To shorten response times, the team lowered the effort parameter on its Claude API requests from `xhigh` to `low`. Effort is the setting that trades Claude's capability for speed and cost.

*What users reported.* Diagnoses of tangled bugs read as superficial. The agent answered the literal ticket and stopped there, and it searched the repository less often.

*Why the setting explains this.*

1. Triage is moderately complex work. On Claude Opus 4.8, `low` is reserved for short, scoped jobs and for latency-sensitive workloads where intelligence is not the priority. Moderately complex tasks at that level run some risk of under-thinking.
2. Claude Opus 4.8 honors the effort level strictly, most of all at the bottom of the range. At `low` and `medium` it limits itself to what was requested. That restraint helps latency and cost, and it also accounts for the narrow answers.
3. Claude Opus 4.8 leans toward reasoning over tool calls. The lean gives better results in most cases, but effort influences it: `high` and `xhigh` show substantially more tool usage in coding and agentic search. Raising effort is a useful lever for tool use, particularly in knowledge work.

*Actions.* The full triage path goes back up in effort. When Claude Opus 4.8 reasons shallowly on a complex problem, moving to `high` or `xhigh` is preferred over writing prompts to compensate. One quick-look path must stay at `low` for latency reasons, so its prompt gains targeted guidance:

```text
This task involves multistep reasoning. Think carefully through the problem before responding.
```